An `open_telemetry` value passed to `client.with_options()` in the Anthropic Python SDK replaces the client's entire OpenTelemetry option; nothing is merged. A dict containing only `conversation_id` therefore leaves the copied client without settings such as `tracer_provider` and `traces` that the original was given. Unpack the current value first, then add the key being changed.

```python
# Drops tracer_provider and traces
client.with_options(open_telemetry={"conversation_id": "conv_42"})

# Keeps them
client.with_options(
    open_telemetry={**client.open_telemetry, "conversation_id": "conv_42"}
)
```